**Resumable Messages: platforms, terms and Bedrock exceptions**

Resumable Messages, which finishes a paused Claude turn in later requests, has beta status on the Claude API, Amazon Bedrock, Claude Platform on AWS, Claude Models on Google Cloud (Anthropic managed and Google managed), and Microsoft Foundry. It is provided under the customer's agreement with Anthropic, such as the Commercial Terms of Service, and the Beta Services section of the Service Specific Terms. Amazon Bedrock doesn't offer it in AWS GovCloud, and bedrock-runtime supports it through InvokeModel only, not Converse.